Did a particular case improve in round one and slip in round two? Answering that during eval hill-climbing, the iterative tuning of a Claude-powered app against a fixed eval, calls for a per-case history. One exists as a table of primary-metric means, case by case, with a column for each round. Running the report builder, full or lite, derives it. In the default `.claude/hillclimb/<flow>/` layout the table is found at `trajectory/scores.tsv`.